Planning next quarter's work, a team that builds quoting software for print shops sketches a setup: agents on a server that they operate, plus automatic review that flags risky sessions. The lead developer searches for a sign-up button and finds none.

The product that matches is self-hosted Claude Managed Agents, and its review feature is risk detection. To request access, the team contacts its Anthropic account team. A developer who belongs to a Claude Console organization that already has access signs in to the Claude Console at https://platform.claude.com and switches to that organization.

Risk detection itself is turned on in the console on the team's own server. That requires a release that includes the feature, the `admin` role, and an inference credential that can call Claude Haiku 5.5 (`claude-haiku-5-5`).